**Fast mode blocked by a plan, credits or organization policy**

When fast mode is unavailable because of the account or the organization, the TypeScript Agent SDK identifies the cause with a code. An account without the required paid subscription or usage credits gets `free`, and one with usage credits switched off gets `extra_usage_disabled`. An organization that disabled fast mode produces `preference`. If the organization's `availableModels` allowlist omits the fast mode model, or the provider refused fast mode for the session's model, the code is `model_not_allowed`. These values appear in `fast_mode_disabled_reason` on `SDKResultMessage`, with Claude Code v2.1.219 or later.